Organization discovery is a way for people to join a Claude Team or Enterprise organization on their own. Once discoverability is enabled, a colleague whose email domain matches the organization's can find it during signup and request to join, and no invitation is needed. The organization chooses how those requests are handled: people can be added automatically, or they can be required to wait for approval.